**C#: we've always set `ApiKey` and `AuthToken` together. Keep doing that?**

*It worked on v12 of the `Anthropic` package, and I assumed nothing changed.*

Pick one. In v12, a client with both an API key and an authentication token sent both, each in its own header. Version 13, which uses Claude API version `2026-10-21`, sends either in `Authorization`, so a client holds one credential: `ApiKey`, `AuthToken`, or `ClientOptions.Credentials`.

```csharp
// v12: sent both. v13: throws an ArgumentException
AnthropicClient client = new() { ApiKey = apiKey, AuthToken = token };
```

A single credential is valid:

```csharp
AnthropicClient client = new() { AuthToken = token };
```

`null` doesn't count as a credential, so to swap the one in `ClientOptions` that you built yourself, set the old one to `null` first.